Because the reasonableness of a company's secrecy efforts depends on the specific facts, a first-pass review can inventory those efforts without judging them. That is the approach taken in the trade secret mode of `/ip-legal:infringement-triage`, a skill from Anthropic's claude-for-legal repository. Under its instructions, Claude produces a list showing which protective measures exist and which are absent, and the triage leaves undecided the question of whether the measures were reasonable.